A courier app runs route-explainer workers whose tokens identify them as `worker:Routes-01`, `worker:Routes-02` and so on. The developer enters `worker:routes-` as the allowed start of the subject, and every worker gets `401 authentication_error` when asking for Claude API credentials.

The setting is `subject_prefix` in the `match` block of a Workload Identity Federation (WIF) rule, which decides which JWTs can be exchanged for Anthropic access tokens. Two things are wrong. Despite its name, `subject_prefix` is an exact match against the JWT `sub` claim unless it ends with `*`. It is also case-sensitive, so `routes` doesn't match `Routes`. The corrected matcher is:

```json
"match": { "subject_prefix": "worker:Routes-*" }
```

With the trailing `*`, the `sub` value must start with the characters before it. To admit a single worker, use its full subject, such as `worker:Routes-01`, with no asterisk.